**Declaring a version of Claude's code execution tool**

To give a beta Claude Messages API request the code execution tool, a developer writes a definition with a dated `type` and a constant `name`. The date suffix can be 20250522, 20250825, 20260120 or 20260521, which yields `code_execution_20250522`, `code_execution_20250825`, `code_execution_20260120` and `code_execution_20260521`. Whichever of the four is selected, the string that the model uses to call the tool, and that shows up in `tool_use` blocks, stays `"code_execution"`.

```json
{"type": "code_execution_20250825", "name": "code_execution"}
```